**Claude Code is installed. Does IT now have to attach my work license to it by hand? We're on Claude Enterprise.**

No manual linking step is needed. Open a terminal and start Claude Code:

```bash
claude
```

When it asks how you want to log in, pick "Claude account with subscription". Then authenticate through Enterprise SSO (your company's single sign-on) with your corporate credentials. As soon as that authentication succeeds, your seat subscription is linked to Claude Code automatically.

The admin's part comes earlier, because your seat type has to include Claude Code. On legacy seat-based plans that means a Premium seat. On usage-based plans, Chat + Code and Claude Enterprise seats include it, while Chat seats don't.